One settings file controls everything in a ski resort's snow-report bot: the instructions, the model choice, the tool list and the setup of the machine that runs the scripts. Whenever the developer edits the wording of the instructions, he has to scroll past machine settings and worries about breaking them.

Claude Managed Agents, the hosted agent product in which Anthropic runs the agent loop, keeps those two concerns in separate configurations. The agent config defines the agent itself: its tools, skills, model and system prompt. The environment config defines where the agent runs: the sandbox in which its tools execute.

To migrate, he sorts the old file into two parts. The instructions become the system prompt and go into the agent config along with the model and the tools. The sandbox settings go into the environment config. Each morning's report is then a session, the name for one run.